**Worked example: preparing a Kubernetes cluster for an MCP tunnel upgrade in Claude Enterprise**

A platform team runs an MCP tunnel in Claude Enterprise on Kubernetes, installed with Helm. The components it deployed, called the tunnel stack, include `tunnel-client` (the tunnel client), `setup` (the setup component) and `mcp-proxy` (the stack's proxy to the team's MCP servers). An upgrade is planned, and the engineer in charge collects three things first.

*The target release.* Each release of the tunnel stack is listed with its version and its digests. The engineer copies both for the chosen release into the change ticket.

*The current configuration.* Proxy settings and chart values are both part of how the stack is configured. The engineer attaches the settings and values now in use to the same ticket, next to the release details.

*The network paths that upgrades use.* The cluster's firewall filters by hostname. During runtime, the tunnel client holds long-lived connections to `elm.relay.anthropic.com` and `maple.relay.anthropic.com` on 443 TCP. Install and upgrade call for other destinations:

| Who connects | Destination | Port | When |
| --- | --- | --- | --- |
| Helm, cluster nodes, and Docker | `us-docker.pkg.dev` or your own registry mirror | 443 TCP | Install and upgrade |
| cosign | `us-docker.pkg.dev` and `tuf-repo-cdn.sigstore.dev` | 443 TCP | Verification before an install or upgrade |

The engineer finds that `tuf-repo-cdn.sigstore.dev` is blocked and asks for it to be allowed, since cosign needs it for verification. The team also operates a forward proxy for the tunnel, but only the stack's connections to Anthropic go through it, so the registry and cosign destinations have to be reachable apart from it. No inbound firewall rule is requested, because the stack needs none.